OpenSEO, a search engine optimization (SEO) plugin for Claude, names site audits and backlinks among the tasks it supports, and its Claude marketplace listing shows tools for each. Three tools relate to site audits:

- `get_audit_issues`
- `get_audit_pages`
- `get_audit_status`

Two tools relate to backlinks:

- `get_backlinks_overview`
- `get_backlinks_profile`